**Q: Say my research doesn't line up neatly with the slide template. Something's missing here, there's too much there. What is the Pitch Agent's pitch-deck skill meant to do about it?**

The skill's Content Mapping Reference, in Anthropic's `anthropics/financial-services` repository, names three kinds of gap and pairs each with a fix. Missing data means the template requires something the sources lack; the fix is to flag it for the user or search for additional sources. Extra data means the sources contain material with "no template home"; the fix is to confirm whether it should be excluded or whether the template needs adjustment. A format mismatch means the data exists but in the wrong format; the fix is to transform it to the required format. All three are resolved before the template is populated.